Section is an AI workforce transformation company based in North America. Anthropic's customer case study classifies it as a small business in the professional services industry and lists its product as the Claude Platform. According to that case study, Section uses Claude to help both companies and individuals become proficient, confident and effective with AI.